Members cannot start using Salesforce's plugin for Claude until two kinds of admin have finished their work. The access request comes from a Salesforce admin. A Claude admin follows by picking an installation preference and connecting the MCP connector, which links Claude to Salesforce. Only after both do members activate the plugin. This sequence is the rollout path for Salesforce in Claude, which is in beta on all paid plans for organizations that Salesforce approves.